**Do I have to write IAM policies from scratch for Claude Platform on AWS, or are there ready-made ones?**

Ready-made ones exist. Claude Platform on AWS, the Anthropic-operated Claude platform that you reach through an AWS account, controls access with AWS IAM. For common access patterns, AWS offers five managed policies:

- `AnthropicFullAccess`
- `AnthropicReadOnlyAccess`
- `AnthropicInferenceAccess`
- `AnthropicLimitedAccess`
- `AnthropicSelfHostedEnvironmentAccess`

Anthropic's reference on IAM actions for Claude Platform on AWS shows which actions each of the five grants. That reference also holds the full action list, the mapping from routes to actions, and more sample policies. A custom policy remains an option: standard IAM syntax lets you allow or deny particular API actions on particular workspaces, with action names in the form `aws-external-anthropic:<Action>`, such as `aws-external-anthropic:CreateInference`.